Token counts for one brewery keep climbing in the Console of a label-copywriting service, yet the money figure for that brewery stays flat. The founder fears that costs are being lost somewhere.

This is the expected picture under Linked billing, the Claude Platform OAuth beta in which a customer's Claude organization pays for requests your app sends with `bill_to` set to `"user_profile"`. On your User profiles page, https://platform.claude.com/customers/user-profiles, such a request counts in **Requests** and **Tokens** for the brewery's profile. It doesn't count in **Your spend**, because the brewery paid, not you.

Allow for delay when reading the page. It updates about once an hour, and a given request can take a few hours to appear. The faster view belongs to the brewery: its Admin or Billing members see your app's spend on their Linked platforms page within about a minute.